**Q: Surely site filtering for web search is reserved for the bigger Claude models? I want to swap in a smaller one and worry I'll lose my blocklist.**

There is no such reservation. Web domain restrictions, meaning the `allowed_domains` and `blocked_domains` lists on `web_search` and `web_fetch`, give their model support as all models for every API and platform pairing where the feature is listed. That is true in the Messages API and in Managed Agents alike.

What does vary is the platform. The Messages API version is Available on five platforms. The Managed Agents version is in Beta and is listed on the Claude API, Claude Platform on AWS, and Claude Models on Google Cloud (Anthropic managed). Check the API and platform you use, not the model.